**`--user` and `x-amz-security-token` in a Bedrock Stream Events call**

`--user` is the curl option that carries the AWS credentials when a request to Stream Events is signed with AWS Signature Version 4 (SigV4). Stream Events is the beta endpoint that streams a Claude Managed Agents session's events on Amazon Bedrock. The option's value is the access key ID and the secret access key, joined by a colon. Anthropic's sample request also sends the AWS session token, and it does so separately, in the `x-amz-security-token` header.

```bash
--user "$AWS_ACCESS_KEY_ID:$AWS_SECRET_ACCESS_KEY" \
-H "x-amz-security-token: $AWS_SESSION_TOKEN"
```